Andy Fang, DoorDash's co-founder, said it is hard to predict who the early adopters and power users of coding agents will be. His explanation on Office Hours with Boris Cherny was that coding agents are very disruptive to a workflow. Some people who might be very productive in their current setup are initially resistant, while others "who you would not have guessed" embrace the tools.